**Allowlist or single exclusion, managed as infrastructure code**

A team that keeps its Claude Managed Agents (beta) agents in Terraform can restrict Model Context Protocol (MCP) tools in either direction. To allow only chosen tools, turn the default off:

```hcl
tools = [
  {
    mcp_toolset = {
      mcp_server_name = "github"
      default_config  = { enabled = false }
      configs = [
        { name = "get_issue", enabled = true },
        { name = "list_issues", enabled = true },
      ]
    }
  },
]
```

To block just one, drop `default_config` and use `configs = [{ name = "delete_repository", enabled = false }]`. Both forms belong in the `tools` argument of the `anthropic_beta_agent` resource.